Café owners on the same street should not end up with matching websites, so the developer of a menu-site generator used to depend on the `temperature` setting to make each run look different. With Claude Opus 4.8, the approach to use for design variety is a prompt that makes the model offer choices before it writes any code:

```text
Before building, propose 4 distinct visual directions tailored to this brief (each as: bg hex / accent hex / typeface — one-line rationale). Ask the user to pick one, then implement only that direction.
```

Each proposal is a background color, an accent color, a typeface and a one-line reason. The café owner picks one, and Claude Opus 4.8 implements that direction alone. This step breaks the model's persistent default of cream backgrounds and serif display type, gives the owner control, and produces meaningfully different directions across runs.